`.mcp.json` is Claude Code's project-scope configuration file for Model Context Protocol (MCP) servers, and it lives in the project root. Its server entries use the same JSON format as entries at local and user scope, which are stored in `~/.claude.json`. Of these files, `.mcp.json` is the one most worth writing by hand: it's checked into the repository, where it doubles as configuration-as-code for your team.